The year-end 1099 worked example in the tax-season-organizer skill, part of Anthropic's Small Business plugin, runs in four steps. Step 1 pulls contractor payments from all sources. Step 2 aggregates and deduplicates those payments by payee. Step 3 applies the USD 600 threshold and checks whether each contractor has a W-9, the IRS form that a contractor provides to the business, on file. Step 4 delivers a 1099 prep list to the business owner, who in the sample is an agency owner named Marcus.